**Q: A colleague told me the "Asset Balances - Archives" report in TRES only works if a snapshot already exists for the date I pick. Is that true?**

Yes, your colleague has it right. The tres-report-create skill in the TRES Finance plugin for Claude Code says the `ARCHIVED_BALANCES` report is triggered through the `organizationBalance` query and requires an existing commit snapshot for the target date. When no such snapshot exists, the report stays pending. For that reason the skill prefers `HISTORICAL_BALANCE`, the Time Capsule report, when you need balances for an arbitrary date.